On the Claude API's Get Connector Request Block endpoint, `organization_id` is restricted for most keys. Unless a key has the `read:compliance_org_data` or `read:org_audit` scope and was created for all of a parent organization's linked organizations, it may pass only its own organization's ID in this query parameter. Naming another organization returns a 404. The endpoint reads a block on one directory connector and sits in the beta Connectors API, which is for Claude Enterprise organizations and not for Claude Console or HIPAA-readiness organizations.